`summary.json` is an optional file in a variant directory of an eval built with `/claude-api build-eval` for a Claude app. Its fields are `description`, `label`, `target` and `suspicious`. The `target` field takes one of four values: `"system_prompt"`, `"skill"`, `"tools"` or `"code"`. When a variant has no `summary.json`, the report builder falls back to the first line of `change.md`, the file explaining what changed and why.